# Design note: what stays frozen and what changes in a live Claude conversation

Preserved thinking on the Claude API ties each `thinking` block to the content that preceded it. The prefix check tests that content on replay, so our harness treats parts of a running conversation as frozen. This note lists the frozen parts and the cases that override them.

**Opening message.** It is resent exactly as last sent. One exception exists: a deliberate move of a file out of the opening message or out of `system`. Such a move is an edit that invalidates all earlier thinking in the conversation.

**Safety updates.** Freezing does not delay them. A tool we pull for safety reasons is announced to running conversations with an appended `tool_removal` block, and a safety-driven instruction change arrives as an appended system message.

**Material that must be deleted.** Keeping thinking valid never justifies resending a secret, injected text or personal data we must delete. It comes out of `system` and `tools` in live conversations as well as new ones, and every thinking block in the affected conversations is deleted.

**Conversations that span models.** Where models already carry separate `system` or `tools`, each keeps its own latest version. That alone does not pass when a model prefix-checks blocks written by a different model, so requests to the checking model carry `prefix_mismatch_behavior` set to `"drop_block"`. Because that value depends on `adaptive` thinking, routes without adaptive thinking consolidate on a single shared `system` and `tools` and delete all prior thinking once.